`query()` and `ClaudeSDKClient` are the two ways that the Python Agent SDK (the `claude-agent-sdk` package) offers for interacting with Claude Code. `query()` is a function intended for one-off tasks. `ClaudeSDKClient` is a class intended for continuous conversations. Picking between them is mostly a question of whether the work is a single job or an ongoing dialogue with Claude.